**Study notes: organization endpoints with a fixed final segment (Anthropic TypeScript SDK)**

Several beta methods under `client.beta.organization` in the Anthropic TypeScript SDK map to paths that end in a fixed word naming the operation. Comparing them with the plain `retrieve` and `list` calls makes them easier to recall. The notation `{ ...params }` means the parameters object.

**Connector requests.** The plain reads are `connectorRequests.list({ ...params })`, a GET on /v1/organizations/connector_requests returning `BetaConnectorRequestsPageCursor`, and `connectorRequests.retrieve(directoryConnectorID, { ...params })`, a GET on /v1/organizations/connector_requests/{directory_connector_id} returning `BetaConnectorRequest`. The identifier is the directory connector ID. Adding `/approve` or `/deny` to that second path and switching to POST gives `approve(directoryConnectorID, { ...params })` and `deny(directoryConnectorID, { ...params })`. Each hands back a `BetaConnectorRequest`, the same type that `retrieve` returns.

**Plugin versions.** With `plugins.versions.retrieve(version, { ...params })`, a GET on /v1/organizations/plugins/{plugin_id}/versions/{version}, the result is a `BetaPluginVersion`. Adding `/content` gives `plugins.versions.download(version, { ...params })`, which stays a GET but returns a `Response` carrying the version's content. The positional argument of both is the version, never the plugin ID.

**Plugin marketplaces.** Validation attaches to the collection path, with no ID in it. The method `pluginMarketplaces.validateArchive({ ...params })` posts to /v1/organizations/plugin_marketplaces/validate_archive, and `pluginMarketplaces.validateRepository({ ...params })` posts to /v1/organizations/plugin_marketplaces/validate_repository. A `BetaPluginMarketplaceValidationReport` comes back from either. The method names are in camel case, while the path segments use underscores.